**One worker stuck, two with nothing to do**

Sofia maintains an open-source charting library. Her coordinating Claude session split a feature into three big chunks for three helper instances; two finished, and the third is stuck with nothing that can be handed off.

She is using agent teams in Claude Code, which are experimental and require `CLAUDE_CODE_EXPERIMENTAL_AGENT_TEAMS=1` in settings.json or the environment. The coordinating session, called the lead, breaks work into tasks and assigns them to teammates automatically, so Sofia doesn't have to write the task list herself. When the lead creates too few tasks, she can ask it for a finer split:

```text
Split the work into smaller pieces, about 5-6 tasks per teammate.
```

Having 5-6 tasks per teammate keeps everyone productive, and it gives the lead work to reassign when a teammate gets stuck.